The document and media toolset of a Claude Managed Agents (beta) cloud sandbox is pre-installed. `ffmpeg` processes audio and video. ImageMagick (`convert`, `identify`) manipulates images. `pandoc` converts documents, and headless LibreOffice converts Office documents. The Poppler utilities `pdftotext` and `pdftoppm`, along with `qpdf`, process PDFs. `tesseract` performs optical character recognition and comes with English language data. TeX Live supplies `pdflatex`, `xelatex`, and `latexmk` for typesetting.